**Testing the `weather` MCP server in Claude for Desktop**

The `weather` server built in the Model Context Protocol (MCP) "Build an MCP server" tutorial exposes two tools, `get_alerts` and `get_forecast`. Once it is configured in Claude for Desktop, you test it by asking ordinary questions, such as "What's the weather in Sacramento?" or "What are the active weather alerts in Texas?" Claude for Desktop should respond by calling the server's tools. The data comes from the US National Weather Service, so these queries work only for locations in the United States.